**Nothing for the client to execute, yet the advice is missing**

An application using Claude's beta advisor tool may receive a response where the executor model requested guidance, no `advisor_tool_result` followed, and none of the application's own tools need running. The consultation with the stronger advisor model is still outstanding, and resuming the turn makes it run. In the Messages API this state shows up as a `server_tool_use` block without a result together with `stop_reason: "pause_turn"`. That value appears for a dangling advisor call only when the turn contains no client `tool_use` block waiting on the application.